A custom Agent Skill version on the Claude API is a complete snapshot of the Skill's files, not a delta against the previous version. Creating a new version is how you update a Skill that you uploaded, and that upload has to contain the full file set every time. Whatever you omit is not carried over from the earlier version, whether it is a script or a resource file.